**Calling a plugin's subagent explicitly in Claude Code**

A user who wants a specific plugin subagent, a separate assistant Claude can delegate to, has to know its full name. Claude Code builds that name from the plugin's name, a colon, and the agent's frontmatter `name`, falling back to the agent's file name if the field is absent. For `agents/security-reviewer.md` in `my-plugin`, the result is `my-plugin:security-reviewer`, and typing `@agent-my-plugin:security-reviewer` invokes it. The general form of the explicit call is `@agent-<plugin>:<name>`.